**My MCP server answers `curl` requests fine. What should I verify once I've added it to Claude as a custom connector?**

Check three things. First, confirm the connection, meaning Claude can reach the server at the URL you added. Second, review the tool list and make sure the tools you defined appear, for example `roll_dice` if you built the dice server from Anthropic's MCP quickstart. Third, make a real tool call from a chat. A custom connector is an MCP server that you add to your Claude account by URL. On claude.ai, in the Claude desktop and mobile apps, and in Cowork, Claude connects to it from Anthropic's infrastructure over the internet, so a `curl` test against `localhost` doesn't show that those surfaces can reach it.